The `id-token: write` permission lets a GitHub Actions job request GitHub's OIDC identity token, which Workload Identity Federation (WIF) exchanges for a Claude API access token. A WIF workflow grants it alongside `contents: read`. Before the script runs, a step fetches the token with the audience `https://api.anthropic.com` and saves it at the path named by `ANTHROPIC_IDENTITY_TOKEN_FILE`.

```yaml
permissions:
  id-token: write
  contents: read
```

```yaml
- name: Fetch GitHub OIDC token
  run: |
    curl -sS -H "Authorization: Bearer $ACTIONS_ID_TOKEN_REQUEST_TOKEN" \
      "$ACTIONS_ID_TOKEN_REQUEST_URL&audience=https://api.anthropic.com" \
      | jq -r .value > "$ANTHROPIC_IDENTITY_TOKEN_FILE"
```